**A .migration folder showed up after I ran the Migration to AWS plugin. What is it, and can I get rid of it?**

That folder comes from the plugin itself. Migration to AWS, listed in the Claude plugin marketplace on claude.com, may generate a folder named `.migration`, which holds comparison data and migration execution data. According to the plugin's listing, you have two options for it. You may delete the folder upon completion, or you may keep it and use its contents to migrate to AWS. Deleting it is allowed once you are finished, and keeping it makes sense if you plan to go ahead with the move.